**Why does the brief-section-drafter skill warn non-lawyers before a brief is filed? What's actually at stake?**

The warning in this skill, which belongs to the litigation-legal plugin of Anthropic's claude-for-legal repository, explains that filing a brief has legal consequences and names three. First, the brief becomes the record. Second, it binds the client on the arguments and facts asserted in it. Third, a Rule 11 or equivalent certification attaches to the signature. Claude is told to give this warning before filing when the user's configured Role is Non-lawyer, and to follow it by asking, "Have you reviewed this with an attorney?"